**Detecting "Deleting" through the Admin API**

*The Console shows Deleting for our old S3 storage destination, yet the API still returns `draining`. Which one is right?*

Both are. With Amazon S3 customer-owned storage for Enterprise Frontier Safeguards (beta), the Admin API status `draining` means that at least one workspace used the bucket earlier and none uses it now. A `draining` status carries an extra field, `removal_started`, which becomes `true` once a delete has begun. At that point the Claude Console displays **Deleting**.

To spot this state in a script, look for `status.type` equal to `draining` together with a `removal_started` value of `true`. You can't use a storage destination that shows **Deleting**.